`@ag-ui/claude-managed-agents` is an npm package, the upstream adapter that performs the whole translation between Claude Managed Agents and the AG-UI protocol. It maps one AG-UI thread to each managed session and produces live text previews through event delta streaming. Tool activity is sent as `TOOL_CALL_*` events and thinking as `REASONING_*` events. The adapter also interrupts on disconnect and applies a per-turn time cap. Anthropic's copilot-kit-ag-ui quickstart depends on this package and contains no bridge code of its own.